Five hundred errors in an hour sounds serious, yet at 50k requests per minute it is only 0.017% of traffic. Percentages mislead too: if the request volume underneath a ratio also shifts, for instance because clients gave up during an outage, the ratio may drop even as failures increase. For these reasons the `incident-investigate` checklist in Anthropic's claude-tag-oncall plugin has Claude state which denominator it used, report numerator, denominator and ratio side by side, and attach a unit to each figure, distinguishing milliseconds from seconds, bytes from bits, per-second from per-minute and percent from ratio.